Invoices pile up in a bookkeeper's Gmail inbox. She wants each one tagged and moved out of sight, and her developer wonders how a script is supposed to act on a message.

Listeners in the Claude Agent SDK email-agent demo (anthropics/claude-agent-sdk-demos) are event-driven TypeScript scripts, and each handler receives a `ListenerContext` object that performs the actions. It offers `notify(message, options)`, `archiveEmail(emailId)`, `starEmail(emailId)`, `unstarEmail(emailId)`, `markAsRead(emailId)`, `markAsUnread(emailId)`, `addLabel(emailId, label)` and `removeLabel(emailId, label)` for Gmail labels, and `callAgent<T>(options)`, which calls Claude with a prompt and returns a structured response. The demo's examples pass `email.messageId` as the email ID.

```typescript
export async function handler(email: Email, context: ListenerContext): Promise<void> {
  if (!email.subject.toLowerCase().includes("invoice")) return;

  await context.addLabel(email.messageId, "Invoices");
  await context.archiveEmail(email.messageId);
}
```

The demo treats actions such as archiving as permanent, so the filter needs to be precise.